Requests to an Anthropic workspace that leave out the inference geo parameter fall back to a workspace-level choice of either "global" or "us", with 'global' applying when nothing is configured. If the workspace restricts its permitted geos through `allowed_inference_geos`, the fallback has to appear in that list; the requirement is lifted when the list is `"unrestricted"`. In the Anthropic Terraform provider this fallback is `data_residency.default_inference_geo` on `anthropic_workspace`, and dropping it from the configuration leaves the current value unchanged.